As AI speeds up how quickly organizations identify vulnerabilities and risks, it will also matter more and more for responding just as quickly. That forecast came from KPMG's Todd Lohr, the firm's US Vice Chair and Head of Client Technology & Innovation, who said in an Anthropic interview published November 23, 2026 that it would be visible "in the next several months." Lohr called it an "acceleration effect."